Tidio, a customer service platform for e-commerce whose local market is Poland, was an early adopter of Claude. In mid-2023 it became the second company worldwide to release a Claude-powered conversational AI product, according to Anthropic's customer story. Its Claude-powered agent, Lyro, handles customer interactions across multiple channels, including live chat and email.